A finance partner reviewing software spend asks why a company would give developers and salespeople the same AI product rather than separate ones. World Wide Technology (WWT) made that choice, and Anthropic's case study gives its two reasons. The first was the kind of work Claude could take on: it could act as an agent, carrying a task through many steps. The second was that this capability could reach everyone at WWT. Claude Code gave engineers an agent for building software, while Claude gave sellers, sales operations and every other team an agent for their own work. With one set of tools in front of engineers and business teams alike, WWT could also govern access to company data in one place.